A typo slips into the permission string that Sofia, a release engineer, puts in her company's Claude manifest for Word. The build passes, but users get a Microsoft error at sign-in. She then asks whether she could deliver the corrected value from her configuration server instead.

The `build-manifest.mjs` script in the claude-for-msft-365-install plugin enforces that `entra_scope` is paired with `graph_client_id`, but it accepts any non-blank scope string. Entra validates the syntax at sign-in, so a malformed scope surfaces as an `AADSTS` error rather than a build failure.

Her configuration server cannot help. Both keys are manifest-only, because the Claude Office add-in needs them to initialize NAA before it can read extension attributes or call the bootstrap endpoint, so neither can arrive through those layers. Sofia fixes the string and regenerates the manifest. With `entra_scope` unset, the add-in sends the ID token.